**A knowledge base that seems out of date**

Field technicians at an elevator company say that their Claude project no longer reflects the newest manuals. Knowledge manager Zanele suspects that someone unhooked or reconfigured the connection that feeds the project.

Such a connection is a sync source for the project's knowledge base, and the Compliance API tracks it with three activity types. `claude_project_sync_source_created` means that a sync source was connected to a Claude project's knowledge base. `claude_project_sync_source_deleted` means that one was disconnected. `claude_project_sync_source_updated` means that a sync source's configuration was updated. Zanele's two suspicions map to the last two types, and adding the first shows whether anything was connected in its place:

```http
GET /v1/compliance/activities?activity_types[]=claude_project_sync_source_created&activity_types[]=claude_project_sync_source_deleted&activity_types[]=claude_project_sync_source_updated
```